**We restarted our self-hosted Managed Agents server right in the middle of the daily risk detection check, and the check failed. When does the email about flagged sessions go out?**

It waits for the next daily check. That follows from the general rule: risk detection emails about flagged sessions only when a daily check finds new high-risk ones.

Three conditions are packed into that rule. The check must be a daily one, the sessions must be new findings, and they must be high-risk. In addition, a check that fails sends no email, and neither does a check that reaches the daily spend limit. A quiet inbox after your restart is therefore expected.